`MessageCountTokensTool` is a union of 22 tool types in the Claude Messages API. Its members are the custom `Tool`, a bash tool, four code execution versions, two toolsets, a memory tool, three text editor versions, three web search versions, four web fetch versions, two tool search tools and a wait tool.

```
Tool
ToolBash20250124
CodeExecutionTool20250522
CodeExecutionTool20250825
CodeExecutionTool20260120
CodeExecutionTool20260521
BrowserToolset20260801
MemoryTool20250818
ComputerToolset20260801
ToolTextEditor20250124
ToolTextEditor20250429
ToolTextEditor20250728
WebSearchTool20250305
WebFetchTool20250910
WebSearchTool20260209
WebFetchTool20260209
WebFetchTool20260309
WebSearchTool20260318
WebFetchTool20260318
ToolSearchToolBM25_20251119
ToolSearchToolRegex20251119
WaitTool20261101
```